Femi operates a small equipment-rental business. His booking software has no official Claude connector, and each Friday he assembles the same summary by hand.

The Small Business plugin for Claude has two skills for going beyond what it ships with. The first, `build-connector`, links Claude to a tool that lacks an official connector so far, and it uses the Claude connector directory and Zapier to do that. It suits the booking software. The second, `build-agent`, takes a task Femi keeps repeating manually and turns it into a skill, a set of instructions he can run by name or on a schedule. That covers the Friday summary. He starts either one by typing `/` in the chat bar or by describing the job in plain English.